The "Translucent code reviewer" is a custom agent that Translucent founder Jack O'Hara called his favorite. He said it "fans out across a change, reviews it from multiple angles, and synthesizes the results the way one of our senior engineers would but faster than any one person could." Anthropic's "The Claude Code guide for startups" (August 20, 2026) gives it as an example of the custom agents some startups built for code review, testing and CI (continuous integration). Clay is another example: Kareem Amin said it built an agent that handles bug triage from first pass to suggesting code changes for fixes.